Web search in Claude Tag, the Claude app in Slack, runs on Anthropic's servers and needs no setup. A search brings back content from the pages it matches. As a result, Claude can often answer a question about a page from what the search returned, even when it can't open that page's link. Searching and opening a URL take different paths, so a website that is blocked for opening may still turn up in a search.